**Claude Haiku 5.5 gives shorter, blunter replies than Claude Haiku 3.5 did with the identical prompt. Did I misconfigure something?**

The style difference is expected. Claude 4 and later models, which include Claude Haiku 5.5, have a more concise, direct communication style, and they need explicit direction. A prompt written for Claude Haiku 3.5 or Claude Haiku 3 may leave unstated something you now have to spell out.

Make a prompt review part of the migration. If you want a longer explanation or a particular level of detail, say so in the prompt, for example "Explain each step and give one example." Prompting is also how you guide behavior on Claude Haiku 5.5 in place of `temperature`, `top_p`, and `top_k`, which you should omit from requests.